Priya runs legal operations for a private company. Her lawyers discuss deals in chat channels, keep working papers in a shared drive, and use a separate service for deal documents. She needs to know which of those systems a new plugin can reach.

Anthropic's Corporate Counsel Plugin (corporate-legal, in the claude-for-legal repository) lists three integrations that it ships with:

- **Slack** lets it search messages, read channels and find discussions.
- **Google Drive** lets it search, read and fetch documents.
- **Box** serves as data room and document management.

The plugin's README places Slack and Google Drive in its "general bucket." It also states a prerequisite: features that use these services require MCP servers configured in Priya's environment, in `.mcp.json` at the repo or user level, and those servers are not bundled with the plugin. Without them, the plugin falls back to file output, such as drafts written locally.